After importing the acquired company's contracts, an integration program manager opens the tracker and sees that every entry already has a status, although nobody has contacted anyone. He wants to know where those values came from.

They are starting values set by the integration-management skill in Anthropic's claude-for-legal corporate-legal plugin. In `--contracts` mode it has Claude create one tracker entry per contract, holding the extracted fields: counterparty, type, value, mechanism and tier. The initial status follows from the tier:

- Tiers 1 and 2 (Required Consents and other material contracts needing consent) start as `consent_pending`.
- Tier 3 (change of control provisions) starts as `coc_triggered`.
- Tier 4 (contracts that assign automatically) starts as `no_action`.
- Contracts whose assignment mechanism could not be determined start as `not_reviewed`.